**Troubleshooting: a numerically right answer is marked ❌ in a tool evaluation report**

*Applies to:* the Python notebook "Tool evaluation" in the Claude Cookbook (published September 10, 2025), which runs an agent on `claude-sonnet-4-6` and scores its final answers against expected ones.

*Symptom.* The agent's arithmetic looks right, but the task's Correct field shows ❌.

*Where to look.* Every task entry in the Evaluation Report places the Ground Truth Response next to the Actual Response, so compare them character by character. The same entry also gives the Prompt, the Duration, the Tool Calls JSON (each tool's `count` and per-call `durations`), and the agent's own Summary and Feedback, which show how it reached its answer.

*Known case.* The sample run asked for the final amount on $10,000 at 5% annual interest, compounded monthly for 3 years, rounded to 2 decimal places. The entry showed:

```
**Ground Truth Response**: `11614.72`
**Actual Response**: `$11,614.72`
**Correct**: ❌
```

According to the agent's Summary, the calculator had returned 11614.722313334678 and the agent had rounded it by hand. The value matched, but the reply carried a dollar sign and a thousands comma that the ground truth lacked, and the task was scored as wrong. The system prompt, `EVALUATION_PROMPT`, had told the agent: "For numeric responses, provide just the number".

*Effect on the totals.* That run scored 7/8 (87.5%), so this formatting miss was its only failed task. The other summary figures for the calculator with empty descriptions were 22.73s average task duration, 7.75 tool calls per task on average, and 62 tool calls in total. Before blaming a tool for lost accuracy, check whether the failure came from the calculation or from the format of the final response.